Every time a car-parts retailer adds a product category, its developer hand-builds another helper agent and adds it to the catalog agent's list. He wishes the agent could invent a suitable helper itself, or fan a large import out in the background.

His agent runs on Claude Managed Agents (beta) with `multiagent.type` set to `coordinator`. That type supports two things: delegating to subagents that the developer lists, and consulting an advisor model. It can't define subagents on its own, and it can't start workflow runs, in which a program written by the agent runs many agents in the background and combines their results.

Both abilities come with the `multiagent_20261001` type, which also supports listed subagents and an advisor. The API accepts either type, so his other `coordinator` agents can stay as they are. Amazon Bedrock is the exception: it takes only `coordinator`, and advisor models aren't available there.